**How do I put the cache marker on my system prompt specifically? A string has nowhere to attach it.**

Correct, so for manual prompt caching you switch `system` to its array form. In the Claude API TypeScript SDK, `system` accepts an array of text blocks, and each block is an object with `type: "text"` and `text`. Add `cache_control: { type: "ephemeral" }` to the block you want to mark:

```typescript
const response = await client.messages.create({
  model: "claude-opus-5-6",
  max_tokens: 16000,
  system: [
    {
      type: "text",
      text: "You are an expert on this large document...",
      cache_control: { type: "ephemeral" },
    },
  ],
  messages: [{ role: "user", content: "Summarize the key points" }],
});
```

Written this way with no `ttl` field, the cache entry has the default time-to-live of 5 minutes.